If Claude Code won't start on Linux or macOS when you launch an unattended session inside a container, VM, or the sandbox runtime, check which user is running it. The fix for a session running as root is to switch the environment to a non-root user. The refusal happens on these two operating systems whenever root is combined with `--dangerously-skip-permissions`, the flag that lets Claude act without asking you first.